`CLAUDE_CODE_GATEWAY_MODEL_DISCOVERY_TIMEOUT_MS` is a Claude Code environment variable that gives a slow LLM gateway more time to answer the model discovery request. Model discovery is the startup query that adds a gateway's models to the `/model` picker, and the request it sends is:

```
GET /v1/models?limit=1000
```

Without the variable, the timeout is 3 seconds. A gateway that takes longer than the timeout fails discovery silently. The variable requires Claude Code v2.1.269 or later.